**Briefing for admins and team leads: Anthropic's Cowork webinar**

*What it is.* "The Future of AI at Work: Introducing Cowork" is a webinar from Anthropic about Cowork, which Anthropic describes as bringing the execution power of Claude Code to everyone. The webinar is available on demand.

*Who presents.* Boris Cherny and Mikaela Grace are the featured speakers. Cherny is Head of Claude Code at Anthropic, and Grace works in Applied AI at Anthropic.

*What it demonstrates.* The session includes live demos of multi-step workflows. Anthropic lists these as tangible use cases and names three of the real workflows shown:

- research synthesis
- document creation
- data extraction

*What it offers for a rollout.* A getting-started portion gives practical guidance for admins and teams on rolling out Cowork. Anthropic also says that viewers will discover how their team can put the technology to use today.

*The idea behind it.* Anthropic presents the session as a look at the future of AI at work. In that future, as Anthropic describes it, Claude does more than answer questions and actually carries out the work alongside the user. The webinar uses the term "agentic AI" for this, and under the topic "What agentic AI actually looks like" it covers the difference between asking questions and getting work done.